Submitting a standup report, answering a daily check-in or summarizing a weekly recap from Claude becomes possible once a particular Slack and Microsoft Teams assistant is connected. That connection also covers creating polls and surveys, reviewing team updates and reading status reports. The assistant is Geekbot, listed in the Claude marketplace, and the feature is available only with one of Geekbot's paid plans.